The head of IT at a law firm will be among the readers of a new AI usage policy. He wants to know which part will say what material may go into which tool, and which part will say who must attend a course. The policy-starter skill of the ai-governance-legal plugin, in Anthropic's claude-for-legal repository, separates these into items 5 and 6 of the checklist it has Claude present before drafting.

Data handling covers where confidential, client or privileged data can go, data residency, vendor retention terms, and the training-on-data posture. Training and certification covers who has to take training, on what cadence, and the consequences for non-completion. For a firm that has never had a policy, the skill's default starter pack includes Data handling and suggests leaving Training and certification out of v1.